Coaches in a youth swimming league receive meet summaries from an assistant built on Claude. The league has a favored layout, yet some coaches want charts left out. A fixed script feels too stiff to the developer, and loose prose feels too vague.

Medium freedom in an Agent Skill on Claude Platform sits between the two. It takes the form of pseudocode or a script with parameters, and it suits tasks where a preferred pattern exists, some variation is acceptable, or configuration affects behavior. The Skill can offer a Python template:

````markdown
## Generate report

Use this template and customize as needed:

```python
def generate_report(data, format="markdown", include_charts=True):
    # Process data
    # Generate output in specified format
    # Optionally include visualizations
```
````

The template carries the preferred pattern, while `format` and `include_charts` mark where variation is expected.